A procurement manager at a logistics company reads about a way to buy extra Claude capacity for staff who hit their limits, and she goes looking for it in her organization's settings. Her company is on a current usage-based Enterprise plan, and she worries that analysts will use up their included allowance halfway through a project.

She does not need usage credits, and they do not apply to her plan. Usage credits extend the usage included with a seat on Team and seat-based Enterprise plans. A current usage-based Enterprise plan includes no allowance at all, so there is nothing to run out of. Every request is billed at API rates starting with the very first token, and there is no included portion after which credits would take over.